**`.env` on added Docker Compose hosts of an MCP tunnel**

The `.env` file on a Docker Compose host holds `TUNNEL_DOMAIN` and `TUNNEL_ID` for a Claude Enterprise MCP tunnel. When the install uses your own server certificate and you deploy a corrected value, fix this file on every added host (a host added after the first one) whose value is wrong. Such a host keeps taking calls and fails them. If the tunnel ID is new, the edit isn't enough: that host also needs a connect token stored on it.